**Comparison: Your Own Calls and the Library in the GLG Plugin**

The GLG plugin for Claude has tools for two bodies of content: the user's own calls and a library. Its Claude marketplace listing describes the plugin's uses as searching thousands of expert transcripts, exploring insights across industries and reviewing content from one's own research calls, all without leaving one's workflow.

Each body of content has four tools, and three of the four names line up as pairs.

- **Searching.** The calls side has Search My Calls, and the library side has Search Library.
- **Transcripts.** Get Call Transcript is named for calls, while Library Transcript is named for the library.
- **Downloading.** Download Call Transcript is matched by Download Library Transcript.
- **The unpaired tools.** My Calls belongs to the calls group, and Library Event Details belongs to the library group.

The wording of the pairs is not perfectly symmetrical. The call tool for transcripts starts with "Get", whereas its library counterpart is simply Library Transcript. The search tool for calls includes "My", and the library search tool does not.

One claim in the listing is made for the plugin as a whole. According to the listing, every response is grounded in experts who are named and verified and who took part in moderated conversations hosted by GLG. The listing says that this supplies "primary intelligence" for making faster and more confident decisions.